**Q: Could someone paste a curl command that pulls info on one API key in my Anthropic organization? I keep second-guessing how to pass the credentials.**

This command calls the Admin API's Retrieve API Key endpoint:

```bash
curl https://api.anthropic.com/v1/organizations/api_keys/$API_KEY_ID \
    -H 'anthropic-version: 2026-10-21' \
    -H "Authorization: Bearer $ANTHROPIC_API_KEY"
```

The two variables play different roles. `$API_KEY_ID` is the ID of the key you are looking up, and it goes in the URL path. `$ANTHROPIC_API_KEY` is the credential you authenticate with, sent as a Bearer token in the `Authorization` header. It must hold an Admin API key, since the endpoint requires one. The `anthropic-version` header is optional here. The response gives information about the key you named and never contains its secret value.